Every morning, a warehouse analyst named Leilani opens her team's metrics web page and copies the numbers into a chat by hand, so that Claude can compare them with what colleagues are saying in Slack.

She can drop the copying by using the Claude in Chrome connector in Cowork, the workspace in Claude that links to her tools. With this connector, Claude opens the dashboard in a new browser tab and reads it directly. It pulls metrics and context from the page alongside data from her other connectors, such as Slack and Notion.

To set it up, Leilani installs Claude in Chrome and adds it as a connector in Cowork. She then includes the dashboard's URL in her briefing prompt and asks Claude to visit it along with pulling from Slack and Notion.